Manufacturing requirements for drugs and biologics lead to 21 CFR 210-211 (cGMP). A question about a Biologics License Application (BLA) leads to 21 CFR 601, one about a New Drug Application (NDA) to 21 CFR 314, and one about Investigational New Drug (IND) requirements to 21 CFR 312. Claude takes this mapping of subjects to FDA regulations from the table of drug and biologics resources in the research reference of the clinical-trial-protocol skill, which lives in the anthropics/healthcare repository on GitHub.